**Which field identifies the organization of a removed role mapping?**

Code that reads deleted identity provider connections from the Claude Compliance API often needs the organization that each removed group-to-role mapping belonged to. An entry in the `role_mappings_removed` array of an `org_idp_connection_deleted` activity, returned by GET `/v1/compliance/activities`, offers two identifiers. The one to rely on is `organization_uuid`, although it is not set on events recorded before it existed. The other, in the "org_01Ab..." format, is `organization_id`, and it is deprecated in favor of the UUID.